**Recommended code-review prompt language for Claude Sonnet 5**

The coverage-focused review prompt for Claude Sonnet 5 asks the model to report all findings and leave filtering to a later step. It addresses cases where Claude Sonnet 5 finds bugs but withholds those below a stated bar. The recommended wording is:

```text
Report every issue you find, including ones you are uncertain about or consider low-severity. Do not filter for importance or confidence at this stage - a separate verification step will do that. Your goal here is coverage: it is better to surface a finding that later gets filtered out than to silently drop a real bug. For each finding, include your confidence level and an estimated severity so a downstream filter can rank them.
```